Picking a model for a hard reasoning problem or a long-running agent follows an order. Begin with Claude Opus 5.6, which suits most workloads, and measure it with evals. If the scores disappoint, raise the effort level and measure again. Only a gap that survives higher effort calls for the most capable Anthropic model open to all customers. That model is the current Fable, Claude Fable 5.2, requested as `claude-fable-5-2`.